Enterprise Frontier Safeguards (EFS), Anthropic's beta Zero Data Retention offering for Claude's most capable models, has an access condition on Claude Platform. Accepting the terms grants EFS only to organizations that don't process protected health information (PHI), and holding a Business Associate Agreement (BAA) with Anthropic doesn't alter this. For organizations with a BAA, EFS is not currently available on Claude Models on Google Cloud (Google managed) or Amazon Bedrock.